Members of a Claude Enterprise organization can begin a task without first deciding between chat and Cowork, provided one feature is switched on for their organization. That feature is Unified Claude, which Anthropic's Claude changelog calls "one experience for chat and Cowork." While it is enabled, the upfront selection between the two is not part of starting work.